**An afternoon of work that nobody seems to own**

A recruiting firm's internal tool emails each manager a same-day summary of Claude activity. A recruiter used Claude heavily after lunch, yet her line is nearly empty, while the breakdown by product shows spending in a row with no product name.

Both symptoms can share one cause. In a Claude Enterprise Analytics API cost or usage report grouped by `product`, anything not attributed to a known product has `product: null`, and some usage and cost from the most recent hours can sit in those rows. That recent portion has no user either, so the per-user reports, `user_usage_report` and `user_cost_report`, omit it.

A later data refresh assigns the product, and the user when there is one. The tool can show the `null` row as unattributed, mark the latest hours as provisional, and request those days again later, replacing the stored rows.